Half of a car-sharing company's services call the Claude API directly, and the other half go through Claude Platform on AWS. A developer planning a fleet-cleaning scheduler agent needs to know whether the choice of platform blocks the project, and whether some model would get her a non-beta version of the visual builder.

Claude Managed Agents is available on both the Claude API and Claude Platform on AWS, and its status on each is beta. Either half of the company can therefore host the scheduler. As for the builder, the Claude Console agent builder is in beta on every model, so switching from `claude-sonnet-5-6` to `claude-opus-5-6`, or to any other supported model, doesn't change its status. Her project plan should list the feature as beta whichever platform and model she picks, along with the required beta header `managed-agents-2026-04-01`.